SDK tracing and API tracing, the two kinds of OpenTelemetry tracing on Claude Platform, do not share a setup procedure. For SDK tracing, you run an install command specific to your programming language and set up a tracer provider. API tracing is configured by adding a destination, which can be done through the Admin API, Claude Platform's organization management API, or through the Console.